`model_context_window_exceeded` is one of the values the Claude API can return in the `stop_reason` field, which reports why generation ended:

```
stop_reason: "model_context_window_exceeded"
```

It signals that Claude kept generating until the model's context window, the space shared by the conversation history and the new output, was full. Claude 4.5 models and newer return this value by default. Models that came before Claude 4.5 return it only when the request carries the `model-context-window-exceeded-2025-08-26` beta header; without that header, a request whose input plus `max_tokens` exceeds the window gets a validation error.